ALT >3× ULN, ANC <1.0 × 10^9/L and hemoglobin <8 g/dL are example thresholds for Potentially Clinically Significant laboratory values in a trial's safety analysis. Shift tables accompany them, tracking hemoglobin, ANC, platelets, creatinine, ALT, AST and bilirubin from baseline to the worst post-baseline CTCAE grade. Each death is listed individually with a narrative giving its cause, its relationship to the study intervention and its timing relative to the last dose, while serious adverse events and events leading to discontinuation have their own tables. The clinical-trial-protocol skill in Anthropic's anthropics/life-sciences repository sets out this plan.